**Thousands of requests sent, only a few Transcripts in the bucket. Bug?**

A customer holds their own bucket under Enterprise Frontier Safeguards (EFS) and is asking why most of their conversations have no readable copy there.

**Answer:** That pattern is expected. Transcripts are readable copies of prompts and responses, and a customer's bucket receives them only for requests that lead to a Safety Case, which their team then reviews. A request that produces no Safety Case produces no Transcript in their bucket, so the Transcripts aren't a full log of traffic. Don't treat the remaining requests as private from the customer, though: one who holds the bucket and sends requests might infer text that you add to those requests even with no Safety Case.